**Lasso Security and the Claude Compliance API**

Lasso Security integrates with Anthropic's Claude Compliance API to give security teams centralized visibility into Claude activity. Teams see who is using Claude, what those people are doing, and which MCP (Model Context Protocol) servers and skills they invoke. Lasso classifies each interaction against customer-defined policies and provides a full audit trail for compliance. The Compliance API is available to Claude Enterprise plans and Claude Platform customers, but conversation content is not available through it for Claude Platform.